A music festival app models every chat message as a role plus one line of text. The model holds up until Claude calls a tool, at which point the app's parser meets a list where it expected a string.

The `content` of a Claude Messages API message takes two forms in Anthropic's tool loop example. The user's question is a plain string:

```json
{ "role": "user", "content": "What should I pack for Lands End today?" }
```

Other messages hold an array of blocks, each labeled with a `type`:

```json
{ "role": "assistant",
  "content": [{ "type": "text", "text": "Bring a windbreaker, sunglasses, and water." }] }
```

Four block types appear over the loop: `thinking`, `tool_use` for Claude's call, `tool_result` for the function's output, and `text` for the answer. The app's message type needs to accept either a string or an array, and to branch on `type` for each block.